# Two placement errors in Claude agent harnesses: too much authority and too little

Text in a Claude conversation can land where it carries more weight than it deserves, or where it carries less.

**Too much authority.** Stored memory, or an instruction file such as `CLAUDE.md` or `AGENTS.md` that other people can change, may be something the user would not expect Claude to trust. Such text goes only in a `tool_result` block, beginning with its first version. A system message is wrong because Claude follows it as the developer's own instruction. User message text is also wrong, and so is `system` in new conversations. The plainest remedy is an instruction telling Claude to read the file with a tool, with none of the file's text included. The rule has limits: a file the user expects Claude to follow can go in a user message, and an instruction file that only the developer controls can go in a system message.

**Too little authority.** Claude Sonnet 5.5 and Claude Haiku 5.5 are trained to resist prompt injection arriving through tool results. If a harness relays the user's words as a system message right after a tool result, these models can regard the message as untrusted and ignore it. The words belong in a `text` block following the last `tool_result` in the same `user` message. Harness notices go in their own mid-conversation system message after it, never in the block that holds the user's words. Frequency matters on Claude Sonnet 5.5, which can ignore the developer's instructions and reminders when they come after every tool result.

The trailing `text` block and the system message are both append-only. Preserved thinking, which requires the history before a replayed `thinking` block to stay unchanged, is unaffected by the choice between them.